A cloud cost specialist's company bills its teams internal rates that differ by model, so a flat discount would misstate the figures in Claude Desktop on 3P (third-party). The key `inferenceModelPricing` ("Model pricing", an object array, since version 1.37937.0) sets per-model rates that replace Anthropic list price in the Usage page estimate.

Each entry requires five attributes. The rates below are placeholders:

```json
{
  "inferenceModelPricingEnabled": true,
  "inferenceModelPricing": [
    {"name": "claude-sonnet-5",
     "inputPerMtok": 4,
     "outputPerMtok": 18,
     "cacheReadPerMtok": 0.5,
     "cacheWritePerMtok": 4.5}
  ]
}
```

Rates are in USD per million tokens, and `cacheWritePerMtok` applies to 5-minute and 1-hour prompt-cache writes alike. The `name` is a listed model ID or another ID or alias that the provider serves. A built-in Claude ID also covers its dated and provider forms. The rates are ignored while `inferenceModelPricingEnabled` is off, and a `modelPricing` in Claude Code's managed settings takes priority.